Imagine an attestation that the Compliance API's Security posture endpoint showed with no matching stored activity, left out for two runs in a row, and now shows once more. The stand-in record you resolved after those two runs is the one to use: bring it back to open. In the daily Security posture check, that record is the row 10 placeholder, and the rule is to reopen the same one.